A linguist wants her Linux program to receive the actual sound data from Zoom Video SDK sessions so that she can study speech patterns in language practice calls. Before writing any callbacks she asks what the machine itself needs. The partner-built Zoom plugin in the anthropics/knowledge-work-plugins repository states in its Video SDK for Linux architecture guide that Linux requires PulseAudio for raw audio features. The setup has two parts: installing the `pulseaudio` package, and creating a configuration file at `~/.config/zoomus.conf` with a `[General]` section that holds `system.audio.type=default`.

```bash
sudo apt install -y pulseaudio
mkdir -p ~/.config
echo "[General]" > ~/.config/zoomus.conf
echo "system.audio.type=default" >> ~/.config/zoomus.conf
```

The first `echo` writes the section header into the file, and the second appends the audio setting beneath it.